`tool_use` blocks in a Claude API response come from client tools, which the developer's code runs and answers with a `tool_result`. The category covers user-defined tools as well as Anthropic-schema client tools such as the Bash tool. Their counterpart is the `server_tool_use` block, whose `id` begins with `srvtoolu_`. It comes from a tool that Anthropic runs, such as web search, and the developer never sends a `tool_result` for it.